**Q: When a new regulation lands, does the reg-gap-analysis skill bucket it somehow before comparing it to our policy?**

It does. The reg-gap-analysis skill, part of the privacy-legal plugin in Anthropic's claude-for-legal repository, places a new regulation into a rough category while scoping the delta, meaning the difference between the new rule and what the team already complies with. It lists six categories:

- baseline data-protection or privacy law
- sector-specific overlay
- AI-specific regime
- data broker or ad-tech regime
- breach-notification regime
- cross-border transfer regime

The categories are a starting aid. After placing the regulation, the skill has Claude research the specifics for each category that is relevant before drafting the gap analysis.